**Q: We benchmarked effort levels on Claude Sonnet 5 and picked one. A level is a level, so I can just copy that value over to Claude Sonnet 5.5, right?**

No, the names carried over but the behavior behind them changed. Claude Sonnet 5.5 has recalibrated effort levels, so a given level doesn't yield the amount of thinking that the same level gave you on Claude Sonnet 5.

This matters because effort, the Claude API setting, is the main control over how much Claude Sonnet 5.5 thinks. Quality, latency, and cost all move with it. Run a fresh sweep instead: try the levels against your own evals on Claude Sonnet 5.5, and choose from those results instead of reusing the old setting.